**Why apps need reconnecting after a move into Claude Enterprise**

A member who finds that apps linked to a personal Claude account are no longer connected in a new Claude Enterprise account has to set up each one again from the organization account, and add back any custom connectors, as far as the organization's policy allows. The cause is the domain claim: when the company claims its email domain and the personal account migrates, existing connected-app authorizations are revoked instead of being carried over.